Dana runs operations at a logistics firm and has a leadership review next week. The story of her quarter is scattered: some in chat threads, some in spreadsheets, some in emails she half remembers. Each place tells part of it, and she usually spends days stitching the parts into slides.

Claude Cowork fits this job. It sources insights from the tools Dana has connected and builds a deck from them. Claude chases leads across those scattered sources, surfaces what no single source shows on its own, and organizes the presentation around the through-line it finds. Dana gives it a starting point, the decision the deck must support, and the files she wants back. Claude Academy lists this use case, sourcing insights from your tools to build a deck, at about 15 minutes.